A `user.tool_confirmation` event gets a request to itself on a self-hosted Claude Managed Agents server. Sending it together with another confirmation, a message, or a tool result makes the server return a `400` error. Sessions with async tools are exempt from this limit. For all other sessions, send each confirmation separately and put messages and tool results in other requests.